**Our SDK wrapper picks beta headers per model. When a refused Claude request is retried on a fallback model, should it swap them to suit the new model?**

No. Fallback credit, the Claude API beta for retrying a refused request on another model without paying to cache the conversation twice, expects the same betas on both requests. Don't add or drop one because of the model. Three groups are exempt:

- The `server-side-fallback` and `fallback-credit` betas, though the retry still needs one of them.
- `fast-mode-2026-02-01` on the Claude API. On Claude Models on Google Cloud (Google managed), the retry must leave it out.
- `thinking-binding-controls-2026-08-01`, except on Claude Models on Google Cloud (Google managed) and Amazon Bedrock, where it has to match.

Have the wrapper reuse the refused request's list, apart from these.